**If a session in Claude Code's agent view has a question for me, I think I can reply from the list without jumping into the session. Is that correct?**

That's correct. In agent view, the Claude Code CLI screen that lists all your sessions, selecting a row lets you peek at that session's last turn and answer inline. Attaching is a separate action: press Enter on the row to attach to the session. You therefore have two ways to deal with a session that is waiting on you, either a reply from the list or attaching with Enter. Anthropic announced agent view as a research preview on May 11, 2026.